**Self-hosted Agent Proxy pod: command, settings and user**

The self-hosted Agent Proxy for Claude Code, in public beta, can run on a Linux VM or in a Kubernetes pod. The pod takes its command and settings from the example systemd service file written for the VM setup. The process runs as the proxy's non-root user and has access to the files that the proxy reads. In the example image, that user is UID 10001 and the command is the container's entrypoint:

```dockerfile
USER 10001:10001
ENTRYPOINT ["/usr/local/bin/claude", "self-hosted-agent-proxy", "run"]
```